**Q: Is the `claude-api` skill locked inside Claude Code, or can I read its source and use it somewhere else?**

It is open source and not limited to Claude Code. Claude Code bundles it, and it is also published in the Anthropic skills repository at https://github.com/anthropics/skills, from which you can install it in any environment that supports Agent Skills. One way is the `npx` command:

```bash
npx skills add https://github.com/anthropics/skills --skill claude-api
```

The skill gives Claude up-to-date API reference material, SDK documentation, and best practices for building applications with the Claude API and Claude Managed Agents (beta).